**Where's the setting for which language Claude speaks in voice mode? I use both my phone and my computer.**

The path differs by platform. In the Claude mobile app, go to Settings > Voice and dictation and tap "Language" under Voice mode. On the web and in Claude Desktop, open Settings > Capabilities and find Voice > Spoken language. If Voice doesn't show up under Capabilities, go to Settings > General and use Voice > Language instead. These paths set the language for voice mode, the feature in which you talk to Claude and hear its replies. Languages other than English are in beta.